**The guided demo in the Agent SDK workshop**

The guided demo runs one task, a briefing on a fictional company, four times and improves it by layering primitives from the Claude Agent SDK for Python. After a basic chat baseline, it adds tools so the agent can look things up, then sub-agents that research and fact-check in isolated contexts, then hooks with a persistence tool for memory. Each layer contributes a distinct capability, and none requires the developer to write an agentic loop. Three switches in `config.py` control the layers:

```python
ENABLE_TOOLS = True
ENABLE_SUBAGENTS = True
ENABLE_MEMORY = True
```